**Verisk Underwriting Intelligence: Verisk content inside Claude**

Verisk Underwriting Intelligence is a plugin in the Claude marketplace on claude.com. According to its listing, it brings Verisk's underwriting content, insights, workflows and functionality into Claude, where users reach them through conversation. Two qualifiers in that description set the plugin's limits. The material is described as "select," so it is a chosen portion of what Verisk offers for underwriting. Access is also restricted, because the plugin is offered to authorized customers.

The intended users work in insurance. The listing names underwriters, actuaries and product teams, and it extends the audience to "other insurance professionals" as well.

Interaction with the plugin happens in natural language, meaning ordinary written questions and requests. The listing says this conversational approach lets a user do three things:

1. Explore information.
2. Analyze risk.
3. Support underwriting decisions.

The third item is worded as support: the listing presents the plugin as an aid to underwriting decisions. Its tagline summarizes the pattern of use in two short sentences: "Ask questions. Get underwriting insights from Verisk." The listing calls the overall experience "intuitive" and "conversational," which are its own words for the product, and it carries an "Add to Claude" link.